To keep its client happy, the PHP back end of a concert-venue seating helper returns a dummy string as its token. A sidecar proxy adds the real Google access token to each request on the way out, so the app has no credentials of its own.

The dummy isn't needed. The SDK client for Claude Models on Google Cloud (Anthropic managed), the Claude API reached through a Google Cloud project, has a setting for a proxy that attaches the token. With it, the client sends no `Authorization` header. PHP and TypeScript call it `skipAuth`. The base name is `skip_auth`, with `SkipAuth` in Go, `.skipAuth()` in Java, `GoogleCloudClientOptions.SkipAuth` in C#, and `.auth(Auth::None)` in Rust.

Delete the dummy function too, because the setting can't be combined with credential options such as a token provider or credentials object. The `ant` CLI has no setting to skip authentication.